A city planning student wonders whether one could ask a whole city a question without phoning anyone, and see how answers differ across districts. Sim Francisco, the second-place project at Anthropic's Claude Opus 4.8 Build Day hackathon in June 2026, tried this for San Francisco. It is a digital twin, a working software model, of the city's population. The model holds 10,000 synthetic residents drawn from US Census data. Each resident has their own demographics, personal history and worldview, sits on a map of the city, and reacts to the news in real time. When someone asks the city a question, Sim Francisco polls the entire synthetic electorate and goes neighborhood by neighborhood.